**Q: A colleague says every single call to Claude Platform on AWS must carry a workspace header. True?**

Nearly, but there is one exception. The `anthropic-workspace-id` header tells Claude Platform on AWS which workspace a request targets. It is mandatory on inference and resource requests, such as calls to the Messages API, the Models API, the Files API and the Claude Managed Agents endpoints. Requests to the Admin API don't require it.

That header is one of three things that set Claude Platform on AWS apart from the first-party Claude API at the request level. The other two are the base URL and the authentication method. The API endpoints themselves are the same on both.